**A one-off compaction size that seems to be ignored**

Aisha, a mobile developer, has `autoCompactWindow` in her Claude Code settings, which fixes how many tokens of context accumulate before automatic compaction:

```json
{
  "autoCompactWindow": 500000
}
```

For one afternoon's migration she wants a different size without editing the file. The `--autocompact` flag is the right tool: a size passed to it takes precedence over the `autoCompactWindow` key for one session.

She tries the flag, and the window still isn't what she asked for. The cause is a line in her shell profile that sets `CLAUDE_CODE_AUTO_COMPACT_WINDOW`. That environment variable takes precedence over both the flag and the setting, unless Claude Code ignores the variable's value.

The order from strongest to weakest is the variable, then the flag, then the setting. Aisha removes the variable from her environment so the size she passes to `--autocompact` applies.